**Comparing the two components of the Equibles plugin**

The Equibles plugin in the Claude marketplace is for stock research on live market data. Its listing names two included components, and their names differ only in capitalization, so they are easy to confuse. One is a connector called "Equibles", which links Claude to an outside server. The other is a skill called "equibles", a set of instructions that Claude loads.

| | Equibles | equibles |
|---|---|---|
| Kind of component | Connector | Skill |
| What the listing says about it | It connects to mcp.equibles.com | It holds the call budget, citation and card rules |
| Timing stated in the listing | None stated | Load before the first Equibles MCP tool call in a conversation |

An MCP tool call is a request that Claude makes to a tool over the Model Context Protocol. The skill's description ties its timing to those calls: it says to load the skill before the first one in a conversation, and it gives a reason, which is that every Equibles answer needs the rules the skill holds. Those rules concern three things: the call budget, citations and cards.

Both components belong to a plugin whose listing covers a wide range of research material: prices, options, financials, filings with line citations, earnings calls, 13F and insider ownership, screens and valuations. The capitalized Equibles supplies the connection to mcp.equibles.com, and the lowercase equibles supplies the rules for answers.